An admin session in Claude's `ant` CLI begins with four commands, run in a shell that you keep for administration:

```bash
ant profile list
unset ANTHROPIC_API_KEY
ant auth login --profile admin --admin
export ANTHROPIC_AUTH_TOKEN=$(ant auth print-credentials \
  --profile admin --access-token)
```

In the list of profiles (stored sign-ins), an asterisk marks the active one; note it so that you can switch back. The sign-in makes `admin` the active profile, and your other shells use it too. Until you switch back, clients in those shells that rely on the active profile can run as an admin.